**Which headers the token counter takes**

Marek maintains an internal gateway that forwards his company's Claude API traffic and drops any header missing from its allowlist. A team wants to start measuring requests before sending them, and he has to decide which headers to let through on the new route.

The route is the beta `POST /v1/messages/count_tokens` endpoint of the Claude API, which counts a Message's tokens without creating it. It accepts four optional headers:

- `anthropic-version`, a string
- `anthropic-beta`, an array of beta names
- `anthropic-user-profile-id`, a string
- `anthropic-workspace-id`, a string

Marek adds all four to the allowlist. Because each one is optional, his gateway should not reject a counting request for omitting any of them. One example of a beta name is `fast-mode-2026-02-01`, which some models require when the body sets `speed` to `"fast"`.